For a monthly report, an analyst at an e-book subscription service wants to show how each of Anthropic's investigation requests ended. Her Python script raises an error on any request still in progress.

The files are Safety Cases from Enterprise Frontier Safeguards (beta) on Claude Platform. `status.type` is `open` or `closed`, and `status.reason` exists only in a closed file. There it's `null` if Anthropic gave no reason, or else an object whose `type` is one of these:

* `responded`: Anthropic has your response.
* `window_ended`: no valid response came within 7 calendar days of `created_at`.
* `ended_by_anthropic`: Anthropic ended the case before those 7 days ran out.

```python
def outcome(case):
    status = case["status"]
    if status["type"] == "open":
        return "open"
    reason = status.get("reason")
    return reason["type"] if reason else "no reason given"
```

Anthropic can add values, so the report needs a row for unfamiliar ones.